# Troubleshooting Claude Memory Tool Errors

With the Claude API memory tool (type `memory_20250818`, name `memory`, stable with no beta header), your own handler runs Claude's file commands under `/memories` and produces the error text. The entries below explain the recommended messages and their causes, and they apply in any SDK language. Errors go back in a `tool_result` block with `is_error` set to `true`.

**"No replacement was performed"**
A `str_replace` call changes a file only when `old_str`, the text to be replaced, matches verbatim and exactly once. No match produces ``"No replacement was performed, old_str `{old_str}` did not appear verbatim in {path}."`` Several matches produce ``"No replacement was performed. Multiple occurrences of old_str `{old_str}` in lines: {line_numbers}. Please ensure it is unique"``.

**"Invalid `insert_line` parameter"**
The line number in an `insert` call fell outside the range from `0` to the file's line count. The full message is ``"Error: Invalid `insert_line` parameter: {insert_line}. It should be within the range of lines of the file: [0, {n_lines}]"``.

**"Error: File {path} already exists"**
A `create` call targeted an existing file. Such calls are to be expected, since the tool description that Claude sees says `create` "creates or overwrites" a file. This error is the reference behavior, but a handler that overwrites the file is also valid.

**Missing-path messages look inconsistent**
The recommended wording varies by command:

| Command | Message |
|---|---|
| `view` | `"The path {path} does not exist. Please provide a valid path."` |
| `str_replace` | `"Error: The path {path} does not exist. Please provide a valid path."` |
| `insert`, `delete` | `"Error: The path {path} does not exist"` |
| `rename` | `"Error: The path {old_path} does not exist"` |

Only the `view` message lacks the `Error: ` prefix.